**Lecture notes: what a late instruction costs in the Claude Messages API**

Prompt caching lets the Claude Messages API reuse work already done on the opening part of a request, called the prefix. The prefix is hashed in a fixed order that begins with `tools`, continues with `system` and ends with `messages`. To hit the cache, a request has to reproduce a recent request's prefix byte for byte as far as the cache breakpoint.

Consider a data agent on `claude-opus-5-6` that has accumulated dozens of cached turns when its operator decides on a new rule: "from now on, write all SQL as parameterized queries." There are three places to put it.

1. **The top-level `system` field.** This field is close to the beginning of the hash. One extra sentence changes the hash, so the system prompt and every cached message behind it miss, and the full history is reprocessed.
2. **A `user` message.** Claude Opus 5.6 follows instructions given in user turns, but it treats them as the end user's words. A system instruction comes from the application operator and wins when the two disagree, so a constraint that has to survive a contrary request from the end user belongs in the `system` role.
3. **A mid-conversation system message.** This is a `{"role": "system"}` entry appended to the end of `messages`. Earlier content is untouched, the cache entry still matches, only the new message is fresh input, and the rule carries operator priority.

```json
{"role": "system", "content": "From now on, write all SQL as parameterized queries."}
```

The third option also covers a mid-session persona change, and authoritative context that shifts too frequently to be cached, such as a freshness note or a session deadline. It requires a supported model; on other models, migrate or use the top-level `system` field.